After a long afternoon of refactoring in Claude Code, a freelance web developer has lost track of which files she touched and which new ones were created along the way. She wants a security check on that work but does not want to assemble the file list by hand. She also wonders how many files one check can take.

With the Aikido Security plugin for Claude Code, the list is built for her. The plugin automatically identifies the files generated or changed during her session and runs a full security scan on them. One limit applies: a scan covers up to 50 files per request. If her afternoon's work touched 30 files, it falls within that limit. She can start the scan of modified or new files with this command:

```
/aikido:scan
```